**Can a plugin suggestion show up before the user types anything?**

Marketplace operator here. I want people who open Claude Code in our infra folder to hear about a plugin right away.

Use the `cwd` signal in the plugin's `relevance` block in `marketplace.json`. It holds glob patterns that Claude Code tests against the session's working directory. If one matches and the plugin isn't installed yet, Claude Code displays a one-line session-start notification before the user sends a first message. `cwd` is the only relevance signal that can match that early. An administrator must have allowlisted the marketplace in managed settings, since terminal users see no suggestions from it otherwise.